**Q: I'm fairly new to all this. My Azure DevOps repos were cloned with SSH, and I ask Claude Desktop to run git on them in tasks. A coworker said that's going away. What am I supposed to do?**

Your coworker is right if you use Claude for Government or Claude Desktop on third-party (3P). When Claude runs `git` in a chat or task, connecting to Azure DevOps over SSH will stop working. Plan to finish the move by January 4, 2027.

There are two steps. First, set up HTTPS credentials for Azure DevOps. Second, change the remote, which is the address a clone uses to reach the server, to the repository's `https://` URL. Repeat that second step for every clone. If your organization's list of allowed hosts allows the Azure DevOps SSH host, your administrator should also allow the HTTPS host, such as `dev.azure.com`.